Mei is building a typed HTTP wrapper for her university lab's tooling. For the call that looks up one environment in the Claude API, she needs to decide which header fields her request type should carry and what type each one has.

The beta Get Environment endpoint (`GET /v1/environments/{environment_id}`) lists three headers, all marked optional. `anthropic-version` is a string. `anthropic-beta` is an array of `AnthropicBeta` values, so Mei models it as a list. `anthropic-workspace-id` is a string.

Although they are marked optional, every curl example for this endpoint sends `anthropic-version: 2026-10-21` and `anthropic-beta: managed-agents-2026-04-01`. The Claude Platform on AWS example is the one that also sends `anthropic-workspace-id`. Mei makes all three fields optional in her type and fills the first two by default.